**My code puts words in Claude's mouth with a final assistant turn. What do I do on Claude Opus 5.6?**

*That trick worked on Claude Opus 4.5, and now the Messages API answers with a 400.*

The trick is called a prefill, and only Claude 4.5 and earlier models accept it. For `claude-opus-5-6`, make the last entry in `messages` a `user` message. Then pick a replacement according to what the prefill was for:

- **JSON matching a schema:** use structured outputs.
- **Some other format:** describe it in the request's `system` field.
- **Skipping a preamble:** ask for a direct answer in the system prompt.

You can still write `assistant` messages earlier in the conversation, since only one in the last position counts as a prefill. With a system prompt instruction, check the returned text in code, because the opening isn't guaranteed.